Searching files to understand a codebase, editing them to make a change, and running tests to check the outcome are three typical things that Claude does with tools in Claude Code. They correspond to gathering context, taking action and verifying results. Claude keeps going through these overlapping phases until the job is finished, and the name for this repeating pattern is the agentic loop.